**Case analysis: the reasoning behind Emergent's choices**

Emergent, a maker of autonomous coding agents, made several choices on the way to its consumer platform. Anthropic's customer case study gives a reason for each. CEO and co-founder Mukund Jha describes the company as having had "three lives."

**Choice 1: testing or building.** The original product used AI for quality assurance (QA) testing, with agents that could navigate web applications, understand interfaces and verify functionality. On day one of Y Combinator the team asked why an AI that understood applications well enough to test them should not build them. The pivot was immediate.

**Choice 2: enterprise or consumer.** The second product, an enterprise coding agent, topped SWE (software engineering) benchmarks. The trouble lay in feedback, which enterprise sales cycles slowed to months. In January, Emergent pivoted to consumers by packaging the agent into a web platform where anyone could start building immediately.

**Choice 3: which model.** Emergent tested leading proprietary models as well as open source options. The case study, which names no Claude version, says Claude proved substantially better across the dimensions that mattered most, and it cites three results:

- An instruction given once remained consistent through an entire project.
- Command execution was highly accurate in tool-calling syntax and in multi-step workflows.
- Full code files spanning 500+ lines were consistently generated without truncation.